The backend lead at a pet-insurance startup is choosing a small, fast model to route incoming claims to the right queue. She has found several Haiku names in old tickets and blog posts, and she wants to be sure that she builds on the current one.

Claude Haiku 5.5 is that model. Anthropic released it on October 7, 2026, and its lifecycle status is Active (latest). It is built for high-volume, latency-sensitive tasks such as classification, extraction, and routing, which matches claim routing.

On the Claude API she sets the model ID to `claude-haiku-5-5`. If earlier estimates were made on Claude Haiku 4.5, she should redo them, because the newer tokenizer in Claude Haiku 5.5 counts the same text as approximately 30 percent more tokens.